The `/v1/user_profiles` endpoints are not available on Microsoft Foundry. For deployments of Claude in Microsoft Foundry that are hosted on Anthropic, you create user profiles in an organization on the Claude API. The credentials of that Claude API organization serve only to manage the user profiles, while your requests to Claude keep using your Microsoft Foundry credentials.